A user of Aisha's language-practice app reports that an explanation from Claude was halfway onto the screen when it stopped. The app threw the half-finished text away, and the learner had to ask again from scratch.

A stream from the Claude Messages API is occasionally interrupted before the reply is complete. The connection might drop, or the API might send an error event during periods of high usage. An app decides what its user sees afterward, and planning for it takes two steps in any language. First, save the text as it arrives. Second, catch the errors that an interruption raises.

With the text saved, Aisha's app can leave it on screen and ask Claude to finish the reply. In the Anthropic Python SDK, she appends each piece from `stream.text_stream` to a variable and wraps the stream in a `try` block.